**Q: I tried to work out the REST routes for UI state in the email agent demo and guessed `GET /api/ui-state` for the list and POST for updates. Right?**

Neither guess matches the design. The UI State and Components Specification for the email agent demo (anthropics/claude-agent-sdk-demos) is a design spec, not a record of what shipped, and it defines three HTTP endpoints for UI state, the persistent data that components render. Updates use PUT, and the list route is plural:

```
GET  /api/ui-state/:stateId - Get UI state by ID
PUT  /api/ui-state/:stateId - Set/update UI state
GET  /api/ui-states - List all UI states
```

The singular `ui-state` path takes a state ID such as `task_board`, while `ui-states` lists all of them.